`browserExternalPageTools` and `disableBrowserExternalNavigation` are Claude Code settings that restrict the Browser pane in the desktop app. `browserExternalPageTools` keeps Claude's tools off external pages in that pane. `disableBrowserExternalNavigation` limits the pane to localhost, and the limit covers people as well as Claude. Both keys work only in managed settings, the configuration an organization deploys, and not in user, project or local settings files.